The Claude Ship agents, which Anthropic offers for pull requests in GitHub repositories on Team and Enterprise plans, are billed on tokens through usage credits. That billing is separate from the usage included in the plan. Anthropic's announcement of November 23, 2026 carries a warning as well: turning off usage credits doesn't stop an agent that is on.